One malformed reorder request was enough to crash a pet-supply shop's Python assistant, because it decoded Claude's streamed tool arguments with no safety net.

The reorder tool uses fine-grained tool streaming on the Claude API (`eager_input_streaming` set to `true`), so the accumulated string may not be valid JSON. In the manual accumulation pattern for the Anthropic Python SDK, `tool_inputs` maps each `event.index` to its joined `partial_json` fragments, and the `content_block_stop` case of `match event.type` splits into three parts:

```python
match event.type:
    case "content_block_stop" if event.index in tool_inputs:
        raw_input = tool_inputs[event.index]
        try:
            parsed = json.loads(raw_input)
        except json.JSONDecodeError:
            print(f"Invalid tool input: {raw_input}")
        else:
            print(f"Tool input: {parsed}")
```

Only the decode sits in `try`. The `except` branch deals with the raw string as invalid tool input, which cannot be used to run the tool. The `else` branch works with the parsed value.